While debugging a supply-chain forecasting agent on Managed Agents, an engineer notices an unfamiliar entry, `agent.thread_context_compacted`, appearing three times in a long session running Claude Opus 5.5. The log parser flags it as unknown.

That event reports compaction: Managed Agents has condensed the session's conversation history so that it fits the context window. One event is emitted per compaction, so three entries mean the history was compacted three times. Counting these events gives the number of compactions in a session, with no need to estimate it from token totals.

Compaction is always on in Managed Agents, where it is in beta, so the event can appear even though the engineer never enabled anything. The parser should treat it as an expected event in long sessions. Messages API requests using threshold compaction signal it another way, with a `compaction` block in the response.